On Claude Platform, beta headers give developers access to experimental features and to new model capabilities while those are not yet part of the standard API. `managed-agents-2026-04-01` is an example. Claude Managed Agents uses it, and it is required for dynamic workflows, the beta feature that lets an agent write and start a program that runs many agents.